**`store.readiness_grace_seconds` in the Claude apps gateway**

`readiness_grace_seconds` is an optional field in the `store` block of `gateway.yaml`. It sets how many seconds the Claude apps gateway's `/readyz` endpoint keeps reporting ready after Postgres stops answering. Valid values are whole numbers from `0` to `3600`, and the default is `0`. The field requires Claude Code v2.1.282 or later on the gateway server.

```yaml
store:
  postgres_url: ${POSTGRES_URL}
  readiness_grace_seconds: 30
```